**Avoiding the re-upload of a long conversation**

Even with prompt caching enabled, a Claude API client uploads the full conversation on every call, and the API must validate and tokenize all of it once more. Caching removes the model's reprocessing of the prefix but leaves that transfer in place. Avoiding the resend matters more as a conversation fills with images, documents, or hundreds of tool results. The feature that removes it, by keeping the conversation server-side, is message threads.